The operator of a concert ticket site wants to recognize visits in which Claude is browsing the pages for a customer. He plans to compare visitor addresses against Anthropic's fixed outbound ranges, which he already has on file from an MCP server project, and to hard-code the result.

Claude's hosted browser has its own list. It uses the IP addresses listed under `Claude-Agent` at this location:

```text
https://claude.com/.well-known/sail
```

Those addresses can change over time. A copy pasted once into the ticket site's configuration may therefore go out of date, and the operator should consult the `Claude-Agent` entry again instead of treating it as permanent. This is unlike Anthropic's fixed outbound addresses for requests such as tool calls to an MCP server, which don't change without notice.